A freight yard's operations team pinned its cluster to an older build of the agent stack after a rough upgrade. Now a container-tracking agent has to sit out a three-week investigation, and the operator is counting on its working files staying put until it returns.

Before relying on that, the operator has one thing to verify. On a Kubernetes deployment of self-hosted Claude Managed Agents that doesn't run the latest release, they should check whether the `dispatcher.retentionDays` setting can delete files during a pause. The setting's days restart from zero only if the dispatcher recorded the pause. It checks every 5 minutes and records a pause only while the value is above `0`.

A copy removes the dependence on the answer. The operator can mount the `/workspace` volume, named `workspace-<sandbox-name>`, read-only and copy it with a tool such as `tar` that doesn't follow symbolic links.